**Q: Docker, self-hosted Claude Code runner. How do I cap the number of processes?**

Use `--pids-limit` on Docker, or `pids_limit` if the runner is defined in a Compose file. Either one sets `pids.max`, the file that holds a cgroup's process limit, and the scope is a single container. Threads are counted along with processes, so a heavily threaded build uses up the allowance faster than its process count suggests. If the runner has a `--capacity` above one, all its sessions live in that container and share the limit, so base the value on one session's measured peak multiplied by the capacity, plus headroom. The runner belongs to Claude Code self-hosted environments, a public beta on Team and Enterprise plans.